Holding a Python project on the 1.x line of the Claude API SDK takes two bounds: a lower one that rules out 0.x and an upper one that rules out 2.x. The upper bound matters because 2.x sends API version `2026-10-21`, while 1.x sends `2023-06-01`. Written on the `anthropic` entry of a dependency manifest, the two bounds form the specifier `>=1,<2`:

```text
anthropic>=1,<2
```